**Our brand team has a Cafeteria account. Is there a way to ask Claude what younger shoppers think, using that research?**

Yes. The Claude marketplace lists a Cafeteria connector built for brand and research teams that hold a Cafeteria account. Once it is added, you can ask questions in Claude about what young consumers think, and the answers draw on Cafeteria's Gen Next research: brand mentions, demographics and real responses from the young people surveyed. Gen Next is Cafeteria's term for young consumers. The reach of your questions has a limit, though. The connector queries only the responses that your own organization has access to, so it is not a window into everything Cafeteria has collected.